Suppose a company on a Claude Enterprise plan has 10 skills that only its marketing team needs. Adding them through Organization settings > Plugins & skills would give them to the whole organization, including people with no use for them. The better route is to add the 10 skills to a plugin and assign that plugin to the marketing group, so only that group gets them. Packaging single-team skills in a group-assigned plugin is known as scoping skills to groups, an option that Enterprise plans offer.